A craft brewery's ordering agent once logged in to three malt suppliers. Two were dropped last year, and a developer shelved their stored logins, believing that this wiped them out.

In self-hosted Claude Managed Agents, archiving a vault or credential on a release before 0.20.0 can leave its secrets in the database or the secret manager. The brewery's two shelved supplier logins might therefore still be stored. Deleting the archived vaults and credentials is the fix, and it can happen either before or after the upgrade to 0.20.0.

A related check belongs to the same upgrade. Earlier releases could expose secrets, so work out which ones need replacing. The `CHANGELOG.md` in the new archive has an entry for each later release; look there for security fixes that call for replacing keys.